**Advisor tool model table**

The advisor tool (Claude Platform, beta), in which an executor model consults a stronger advisor model, supports five model families. Support alone is not sufficient, since the executor and advisor you choose must form a valid pair.

| Family | Model IDs |
| --- | --- |
| Fable | `claude-fable-5-2`, `claude-fable-5-1`, `claude-fable-5` |
| Mythos | `claude-mythos-5-2`, `claude-mythos-5-1`, `claude-mythos-5`, `claude-mythos-preview` |
| Opus | `claude-opus-5-6`, `claude-opus-5-5`, `claude-opus-5`, `claude-opus-4-8`, `claude-opus-4-7`, `claude-opus-4-6` |
| Sonnet | `claude-sonnet-5-6`, `claude-sonnet-5-5`, `claude-sonnet-5`, `claude-sonnet-4-6` |
| Haiku | `claude-haiku-5-5`, `claude-haiku-4-5-20251001` |